**`search_by_funder` in Claude's bioRxiv connector**

`search_by_funder` is the tool of Claude's bioRxiv connector that discovers research funded by a specific organization, such as NIH, NSF or the European Commission. The funder is specified by its ROR ID, an identifier for the organization. The tool suits grant reviewers and funding officers who track the research output of funded grants.